"Which server do I rent for this?" asks the only engineer at a car-wash chain. She is planning an agent that merges nightly sales files with a shell script and sometimes checks a supplier's price page, and she has penciled in a virtual machine for it.

With a `cloud` environment in Claude Managed Agents, she needs no machine of her own to execute those tools. Anthropic runs the file and bash tools of the prebuilt toolset `agent_toolset_20260401` on the session's container, so the merge script and the file edits happen there. The supplier lookup happens somewhere else: `web_fetch` and `web_search` run on Anthropic's servers.

Her own worker would be required under the other environment type, `self_hosted`, where the developer supplies and runs the file and bash tools. The two web tools run on Anthropic's servers in that case too.